One question from a fleet manager, "Why did van 12 fail inspection?", sets off six API calls in a vehicle maintenance app: Claude pulls service records, sensor logs and parts orders before answering. The developer wants a token allowance for this and can't tell whether the number applies to each call or to the whole question.

With task budgets on the Claude API (beta, header `task-budgets-2026-03-13`), the unit is the agentic turn, also called an agentic loop. A turn is everything Claude does in response to one user message that carries no tool results, and it can span several requests. All six calls about van 12 belong to a single turn, so `task_budget.total` should be sized for them together. The manager's next plain message starts a new turn with a fresh budget, although today the countdown still counts earlier turns' history while it stays in the context.